**Walking from organizations down to people**

Enumerating a directory takes two steps in the Claude Compliance API: list the organizations, then list who is in each. The first step needs `read:compliance_org_data` and the second needs `read:compliance_user_data`, so the Compliance Access Key must carry both scopes to avoid a 403 Forbidden. The second step yields records like this, earliest joiners first:

```json
{
  "id": "user_01WxYzAbCdEfGhJkMnPqRsTu",
  "full_name": "Priya Sharma",
  "email": "priya@example.com",
  "organization_role": "admin",
  "created_at": "2025-06-01T10:00:00Z"
}
```

They come from List organization users, `GET /v1/compliance/organizations/{org_uuid}/users`, paged with `limit` (for example `limit=500`) and `page`.